A capacity request form sits open on the screen of an engineer at a laundromat-payments startup. He needs to state how much cluster space and which local tools it takes to let claude.ai use a machine-status MCP server.

The stack of a Claude Enterprise MCP tunnel runs two pods on Kubernetes, and a rollout adds one more. Each pod requests 1 CPU and 1 GiB of memory, so he asks for room for three pods: 3 CPUs and 3 GiB in total. Sizing for only the two running pods leaves out the rollout.

His workstation needs these tools:

* `kubectl`
* Helm 3.19 or later
* cosign 3 or later
* OpenSSL 3
* bash or zsh, to run the commands